SEP-3398 (accepted 2026-10-14) ties Model Context Protocol (MCP) votes to the freeze calendar, in which soft freeze falls 2.5 months and hard freeze 1 month before release. The rules in effect when a vote concludes are the ones that apply, even when voting began before a freeze. Scheduled votes must conclude and pass ahead of the applicable freeze, and an approved change remains subject to the freeze rules in force when it is merged. After hard freeze, a change must satisfy the emergency criteria and the full Core Maintainer voting requirements.